**Which validation libraries work for `inputSchema` in `app.registerTool`?**

I'm adding tools that Claude can call in my MCP App's view. Will any schema object do, or does it have to be zod?

**Answer:** It doesn't have to be zod, but it can't be just anything. The input schema you hand to `app.registerTool` must be a schema object from a library that implements Standard Schema and offers JSON Schema output. zod qualifies at version 4.2 or later. With zod it looks like this:

```ts
inputSchema: z.object({ name: z.string().describe("The item to add") })
```

If you'd rather write JSON Schema yourself, register through the `onlisttools` and `oncalltool` handlers instead. `app.registerTool` also needs `@modelcontextprotocol/ext-apps` 1.7.0 or later, and these app tools aren't available in every organization or conversation.